Some upgrade failures in self-hosted Claude Managed Agents originate outside the server's own code. When the database migration or the server is stopped on a move from 0.17.0 or earlier, the cause can be the form of a connection string that you wrote or a connection pooler, so check those in advance. Lost session files and failing requests on a move from 0.16.0 or earlier are prevented by completing the "Proxies, firewalls, and model gateways" steps first, which also precede any proxy change.